Publishing someone else's private information without explicit permission is not accepted in Anthropic's K-12 teacher skills project. The same goes for trolling, for insulting or derogatory comments, for personal or political attacks, and for intimidation or discrimination in any form. Harassment is ruled out in any form, whether public or private. A catch-all item adds "other conduct that could reasonably be considered inappropriate in a professional setting." These items form the "Unacceptable behavior" list in the Code of Conduct of the GitHub repository anthropics/k12-teacher-skills.